**Worked Example: A Latency Alert, Handled with the Honeycomb Plugin**

This example follows an engineer who uses Claude Code with the Honeycomb plugin from the Claude plugin marketplace. The opening situation comes from the plugin's own example for one of its agents: a user has received a PagerDuty alert about high latency.

**Connection.** The engineer has already run the plugin's setup command, whose job is to set up the connection to the Honeycomb MCP server for Claude Code:

```
/honeycomb-setup
```

**Investigation.** High latency in production is the kind of problem that the honeycomb-investigator agent is meant for. Its purpose is an autonomous, multi-step investigation of a production issue using Honeycomb, so the engineer hands the alert to this agent.

**A follow-up query on metrics.** Suppose the engineer then wants to look at an OpenTelemetry metrics dataset. The plugin's metrics-queries skill warns that such datasets follow different rules from trace/event datasets. According to that skill, the following are forbidden on metrics datasets:

- bare COUNT
- RATE_SUM
- RATE_AVG
- RATE_MAX
- CONCURRENCY

A query written out of habit with any of these five would break the rules that the skill describes for metrics datasets.

**A board.** Finally, the engineer asks to "make a board". That wording is a trigger phrase of the create-honeycomb-board skill, along with "build a dashboard" and "create a Honeycomb board". A board is Honeycomb's dashboard, and the skill designs and creates one with queries and SLOs (service level objectives).

The sequence used one command, one agent and two skills from the Honeycomb plugin.